**My validator allows exactly six event names in a Claude stream. Too strict?**

*I whitelisted `message_start`, the three content block events, `message_delta` and `message_stop`. Everything else aborts the request. It felt safe.*

That whitelist will abort healthy Messages API streams. Any number of `ping` events can be scattered through a response, each looking like this:

```sse
event: ping
data: {"type": "ping"}
```

Adding `ping` to the list fixes only part of the problem. Anthropic's versioning policy permits new event types to be added, so a name you have never seen can show up later, and your code should handle unknown types gracefully. Give the stream's `error` event its own handling too, since the API might occasionally send one. Unrecognized names should be passed over without failing the request.